**`*`, the every-host value in Claude Tag**

`*` in the `hosts` list of a Claude Tag domain entry matches every host, and two limits apply to it. The entry has to be an allow entry, so a block entry can't use it. It also has to be the entry's only host. Read the Claude Tag admin guidance titled "Allow all hosts" before using it. The Claude Tag API is a beta open to Claude Enterprise organizations only.

```json
{"match": {"hosts": ["*"]}, "action": {"type": "allow"}}
```